# Do and avoid: the moments around a Linked billing approval

Linked billing (Claude Platform OAuth, beta) connects a customer's Claude organization to one of your user profiles so that you can bill Claude API requests to them. Several steps around the approval look finished before they are.

**Before the click**

- Do display, next to the button, which account in your product is about to be linked.
- Do ask the customer to check the Claude account that the approval page displays. The link joins two accounts, and each needs its own look.
- Avoid relying on the exchange response to reveal a mix-up. It doesn't say which organization the customer linked.

**After the code exchange**

- Do tell the customer that they're linked.
- Avoid "Billing is active" or similar wording. An organization can be linked while Anthropic still can't bill it, for example when billing hasn't been set up.

**After the first billed request in testing**

- Do verify in the Claude Console, using a test customer (a second organization of yours). Confirm the link, and then confirm the bill.
- Avoid treating a successful API response as proof that the customer paid. It's a normal response and doesn't identify the payer.
- Do publish the app once the test works, so that customers can link it.

Each stage proves one thing. The code exchange proves that a connection exists, a successful request proves that the Claude API served it, and the Console shows which organization was charged.